**Q: Capacity planning question. Which usage tiers come with a rate limit for fast mode on Claude Opus 5.5, and can our Foundry deployment use fast mode too?**

Three tiers: on October 15, 2026, Claude Opus 5.5 received a default fast mode rate limit in the Start, Build, and Scale usage tiers. That was the day fast mode left research preview for this model and stopped requiring an access request.

On the Foundry side, fast mode for Claude Opus 5.5 became available on Claude in Microsoft Foundry that same date, with a condition: it covered deployments hosted on Azure. Confirm where your deployment is hosted before you plan around it. Both changes named Claude Opus 5.5 specifically.